The MCP connector, through which an agent calls an external tool, has scoping that controls what data leaves the user's Azure environment when Claude runs in Microsoft Foundry hosted on Azure. The webinar "Claude in Microsoft Foundry: Tool Integrations in Practice" explains how that scoping works. It also presents the setup checks that get all five tools running correctly the first time: tool search, the MCP connector, web search, web fetch and structured outputs.